**Support ticket reply: a C# service receives a summary that stops mid-sentence**

Hello Tomasz,

You reported that your C# service calls Claude Opus 5.6 (`claude-opus-5-6`) with threshold compaction turned on, through the `compact_20260112` edit and the `compact-2026-01-12` beta header. You also said that the summary in the `compaction` block sometimes ends abruptly, and that your logs show no failed calls.

You asked where to raise the limit for "the summarization call." No such call exists in this beta feature. The token threshold is set on your ordinary Messages API requests, and when the input reaches it, the API writes the summary partway through the request in progress. The limit that matters is therefore the one on that same request.

Please check `MaxTokens`. This output limit caps the summary too, and a value that is too low can leave the summary cut off or absent. The API returns no error when that happens, which would be consistent with your clean logs. If you compare notes with colleagues who work in other languages, the setting is `MaxTokens` in the C# and Go SDKs, `maxTokens` in the Java and PHP SDKs, and `max_tokens` in Python.

Your ticket shows a value of 4,096, which is below the guidance for this model. Claude Opus 5.6 writes long summaries, so:

- Set the limit to at least 16,000 on that model.
- If a request runs at the `xhigh` or `max` effort level, set the limit to at least 64,000 and stream the response.

A low limit is one possible cause of a short or missing summary, so write back if the symptom remains after the change.

Regards,
Developer Support